**Q: Our developers use Claude Code through Claude Enterprise. I was told that's automatically zero retention, or else that it falls under the API's ZDR agreement. Which is right?**

Neither is. Claude Code used through Claude Enterprise falls under its own offering, named ZDR for Claude Code on Claude Enterprise, where ZDR stands for zero data retention. It applies when Anthropic has enabled it for your organization, so being on Claude Enterprise is not enough by itself.

This offering is separate from the Legacy ZDR arrangement for the Claude API, which covers Claude Code used with pay-as-you-go API keys from a Commercial organization. For how to request enablement and which features are disabled under the Enterprise offering, read https://code.claude.com/docs/en/zero-data-retention.